Operations director Hal opened a document describing a warehouse reorganization and phoned his developer in alarm, thinking the changes had already happened. The file said nothing about when it was made, what was asked, or whether anything ran.

Files saved by the `save_plan_to_file` helper in the Claude Cookbook chief of staff notebook (September 2025) answer those questions. The helper stores output from plan mode in the Claude Agent SDK for Python, where the agent outlines steps without performing them. Each file begins with a title and four metadata lines: Created, Prompt, Model and Plan Source, the last naming where the plan was extracted from. It ends with the note "This plan was generated in plan mode and has not been executed."

```python
with open(plan_file, "w") as f:
    f.write(f"# {title}\n\n")
    f.write(f"**Created:** {datetime.now().strftime('%Y-%m-%d %H:%M:%S')}\n")
    f.write(f"**Prompt:** {prompt_summary}\n")
    f.write(f"**Model:** {model_name}\n")
    f.write(f"**Plan Source:** {plan_source}\n\n")
    f.write("---\n\n")
    f.write(plan_content)
    f.write("\n\n---\n\n")
    f.write("*This plan was generated in plan mode and has not been executed.*\n")
```